**New to the advisor tool here. What should the reminder to my executor actually say? I don't want to invent the wording from scratch.**

Anthropic provides example wording for this mid-conversation nudge, the user message that reminds an under-calling executor model to consult the advisor model through the beta advisor tool in the Messages API. In Python it looks like this:

```python
NUDGE_TEXT = (
    "You have not consulted the advisor yet. If the task has a non-obvious "
    "design decision or a failure mode you haven't ruled out, call advisor "
    "now before committing to an approach."
)
```

The text states that no consult has happened yet, names two situations that justify one (a design decision that isn't obvious, or a failure mode still in play), and asks for the call before an approach is chosen. Send it only when the executor hasn't called the advisor.